**Contents of the Zeeg plugin for Claude**

*Question: What comes with the Zeeg plugin?*

The Zeeg plugin for Claude includes four things: one connector and three skills. The connector is named Zeeg, and it connects to `api.zeeg.me`. The skills are `agent-tuning`, `booking-operations` and `crm-hygiene`, one for each area of Zeeg that the plugin covers. `agent-tuning` deals with Zeeg's AI phone agents, reviewing their calls and suggesting improvements. `booking-operations` handles meetings, such as booking, rescheduling and cancelling them. `crm-hygiene` looks after the Zeeg CRM, for instance by finding duplicate or incomplete people and companies. All three skills act through the Zeeg MCP tools.